Shoppers at a garden center ask an agent about planting dates, and the agent consults saved notes that staff maintain across conversations. The developer attached the notes without choosing an access level.

Those notes live in a memory store on Claude Managed Agents (beta), and the default access is `read_write`. The agent can therefore save text as well as read it. Shoppers' relayed messages are untrusted input, since people outside the team write them. If a message leads the agent to save something false, later sessions read that saved text as trusted memory.

The fix is to attach the store as `read_only`. This applies to an agent exposed to any untrusted input, including webpages, emails and uploads. The exception is an agent that must write to the store to do its job. The planting advisor only looks things up, so `read_only` covers it.